**Stripping preserves the shape of the conversation**

Stripping of earlier thinking edits a request narrowly. The Claude API processes the same user and assistant messages in their original order, and `tool_use` blocks (tool calls), `tool_result` blocks (tool output), text and prompt cache breakpoints all hold their positions. Only thinking blocks are taken out, after a user message that isn't a tool result. This is the default for models that keep only the turn in progress: Claude Haiku 4.5 and, on platforms that still serve them, Claude Sonnet 4.5, Claude Opus 4.1, Claude Opus 4 and Claude Sonnet 4.